A garden-supply catalog keeps a spreadsheet of every bulk job it has sent to Claude for plant-care blurbs. People forget to paste in new IDs, so the sheet is always out of date, and the Go developer on the team wants the list straight from the platform.

Jobs submitted through the Message Batches API can be enumerated with `client.Messages.Batches.ListAutoPaging` in the Claude Go SDK. It accepts a context and a `MessageBatchListParams` struct and hands back an auto-paging iterator, so the developer writes no paging code. The `Limit` field takes a value wrapped in the `anthropic.Int(...)` helper: `anthropic.Int(20)` rather than a bare `20`.

```go
iter := client.Messages.Batches.ListAutoPaging(ctx, anthropic.MessageBatchListParams{Limit: anthropic.Int(20)})
for iter.Next() {
    fmt.Println(iter.Current().ID)
}
if err := iter.Err(); err != nil {
    log.Fatal(err)
}
```